The two certificate slots on an MCP tunnel let an old and a new CA certificate be active together, which allows rotation without downtime. Register the new certificate beside the old one, redeploy your proxy with the new key pair, and confirm that traffic is flowing. Only then click **Revoke** on the old certificate's row in the Claude Console. The revoked entry stays in the list with a **Revoked** badge. MCP tunnels on Claude Platform are in research preview.